**Bedrock `bedrock-runtime`, Converse API: does Claude's Resumable Messages work there?**

Not through Converse. On Amazon Bedrock (`bedrock-runtime`), Resumable Messages, the feature that continues a stopped Claude turn with a resumption token, works only through the InvokeModel API. You can call InvokeModel with streaming or without it, and both are supported.

If your integration is built on Converse, move the calls that need to be resumable over to InvokeModel. The feature is in beta under the header `resumption-2026-10-08`, which you send the way that platform accepts beta features. It is not available in AWS GovCloud.